`{"type": "bash_20250124", "name": "bash"}` is the tool definition that new Claude API bash tool integrations should use. It is the current version and requires no beta header. All current Claude models accept it, as does every model back to the retired Claude Sonnet 3.7.

```python
tools=[{"type": "bash_20250124", "name": "bash"}]
```

An earlier version, `bash_20241022`, is far more limited. It works with the retired October 2024 Claude Sonnet 3.5 model alone, requires the header `anthropic-beta: computer-use-2024-10-22`, and is exposed only in the SDK's beta namespace.